A principal investigator planning a phase 2 chemotherapy study needs ground rules for pausing, lowering and stopping treatment before anyone argues over individual side effects. When dose modifications are required, the clinical-trial-protocol skill in Anthropic's anthropics/healthcare repository has Claude open protocol Section 6.2 with general principles, about 40 lines long. They cover five points. The first is when to hold the intervention, typically for Grade 3-4 toxicities. The second is a specified maximum hold duration, with the example "Hold up to 4 weeks for toxicity resolution." The third is how many levels the dose can be reduced. The fourth is the re-escalation policy, stating whether a dose can go back up after reduction, which is typically no. The fifth is the conditions that require permanent discontinuation. The resulting protocol is preliminary and requires professional consultation.